Letting Anthropic use your Azure Key Vault key for Claude's customer-managed encryption keys (CMEK) takes a role assignment made on that key rather than on the vault that contains it. In the Azure portal, start from the key's own **Access control (IAM)** tab and choose **Add > Add role assignment**. The member to search for and select is Anthropic's service principal, `anthropic-cmek-client-us`. The role it should receive is **Key Vault Crypto Service Encryption User**.